Three days passed before anyone at an event-catering platform noticed that traces from its menu-planning assistant had stopped. The lead developer starts sketching a script that would poll for problems and message the team.

Claude Platform already has email notifications for OpenTelemetry destinations, the OTLP endpoints that the Claude API sends spans to. An organization's admins can get an email in these cases:

* Someone adds a destination.
* Someone changes where a destination sends data, or what it sends.
* A destination's deliveries keep failing.
* The API disables a destination.

The last two match the team's outage. Hearing early matters, because the API disables a destination when all deliveries fail for 24 hours or when the endpoint sends a `3xx` redirect, and spans dropped while it's disabled aren't sent later.